Two colleagues at a travel magazine prepare material for Sanity in different forms. The staff writer drafts destination articles in Markdown, a plain-text format with simple markup. The developer holds hotel records as JSON, a structured data format. They want to know whether either must convert their work before using Claude to put it into Sanity.

The Sanity connector for Claude lists its document creation and editing tools in both variants:

```
create_documents_from_json
create_documents_from_markdown
patch_document_from_json
patch_document_from_markdown
```

The two create tools are for making documents, and the two patch tools are for editing one. By name, create_documents_from_markdown fits the writer's new articles and create_documents_from_json fits the developer's records. Later corrections have the same pairing, with patch_document_from_markdown and patch_document_from_json.